# `gen_ai.output.messages` and the rest of the conversation

`gen_ai.output.messages` is the OpenTelemetry attribute that holds the response to a Claude Messages API request. It appears on the `anthropic.messages.create` server span when the content mode is Full content, the mode that exports prompts and responses. The prompt side is split across two attributes on the same span: `gen_ai.system_instructions` for the system prompt and `gen_ai.input.messages` for the request's messages. Any image or document in span content is represented only by its type.